Losing a worker for an hour is the possible price when a scheduled run in self-hosted Claude Managed Agents halts for an approval while no person is around. Two preparations guard against such stalls. Write the opening user message so the agent knows that no one is present to respond to questions, and configure the scheduled deployment's agent with tools that need no approval.